Comparing an incoming tool call with the string `"GetWeather"` fails to match a tool that the Anthropic Java SDK derived from a class of that name. Tool calls from Claude are labeled in lowercase snake case, which for this class is `get_weather`. The SDK produces the label from the class's simple name unless `@JsonTypeName` sets another one, and code reads it from a `BetaToolUseBlock`, the beta tool call type, with `toolUseBlock.name()`.

```java
// For a tool added with .addTool(GetWeather.class)
boolean wrong = "GetWeather".equals(toolUseBlock.name());   // false
boolean right = "get_weather".equals(toolUseBlock.name());  // true
```